A redirect between the sandbox dispatcher and your server can make requests fail once self-hosted Claude Managed Agents on Kubernetes is upgraded from release 0.16.0 or earlier. The dispatcher in the new release does not follow a redirect response to its destination. The fix is to find the address where the redirect ends and give the dispatcher that address directly, in `ANTHROPIC_BASE_URL`. Make the edit only with the dispatcher stopped, as a live change puts session files at risk of deletion.